**A user pastes a link to a PDF report and wants Claude to answer from it. Is there a built-in tool for reading that, or do I have to download and parse it myself?**

Look at the web fetch tool. Anthropic launched it in beta on the Claude Platform on September 10, 2025, and its job was to let Claude retrieve the full content of specified webpages and PDF documents. A PDF at a given address is one of the two content types it covered at launch, and ordinary webpages are the other. The tool works from pages and documents that are specified, and it returns their full content. The September 2025 release was a beta, so check the web fetch tool's current status before you build your PDF workflow around it.